**Dataset versus raw exports in `daily-production-report`**

In the Claude for Manufacturing plugin, the `daily-production-report` skill reads two kinds of data. Its primary input is the consolidated dataset from the `data-consolidate` skill, which carries the freshness picture and the classified key mismatches. The plan, output and downtime exports supply rows at their native grain, meaning the level of detail at which they were exported. If the dataset and an export disagree on a count, the skill tells Claude to "report both and name which is which." It treats the discrepancy as a finding about the export.